Ravi builds an agent that works through support tickets over many turns. He has tuned how hard Claude works on one prompt, and he now asks whether something similar covers the entire multi-step job.

The feature is task budgets. The Building blocks README in Anthropic's `anthropics/cwc-workshops` repository describes them as the same idea as effort, applied to a whole agent loop. Effort is the dial, with levels such as `low` and `high`, that the README says to reach for before reaching for a different model.

Their release status differs: effort is generally available, while task budgets are in beta, identified as `task-budgets-2026-03-13`. Task budgets have no program of their own among the workshop's six. Ravi finds them by opening `05_effort.py` and reading the comment at the bottom of the file, which shows the feature.